**Q: Go SDK, streaming Claude tool runner: how do I tell text chunks from tool input chunks?**

Use nested type switches. Call `AsAny()` on the event, and when it is a `BetaRawContentBlockDeltaEvent`, call `AsAny()` on its `Delta`. A `BetaTextDelta` exposes `.Text`, while a `BetaInputJSONDelta` exposes `.PartialJSON`. The tool runner, a beta helper that runs your tools and loops with Claude, is created here with `NewToolRunnerStreaming`, and `event` is an item from one of the streams that `runner.AllStreaming(ctx)` yields:

```go
switch eventVariant := event.AsAny().(type) {
case anthropic.BetaRawContentBlockDeltaEvent:
	switch deltaVariant := eventVariant.Delta.AsAny().(type) {
	case anthropic.BetaTextDelta:
		fmt.Print(deltaVariant.Text)
	case anthropic.BetaInputJSONDelta:
		fmt.Print(deltaVariant.PartialJSON)
	}
case anthropic.BetaRawMessageStopEvent:
	fmt.Println()
}
```

The final case prints a newline when a `BetaRawMessageStopEvent` arrives.